**Q: Every claim in my token matches the Claude federation rule, so I suspect the signature step. What do I verify there?**

Check the JWKS, the set of public keys that Anthropic uses to verify signatures in Workload Identity Federation (WIF). The test depends on the issuer's `jwks.type`:

- `discovery`: fetch `<jwks.discovery_base or issuer_url>/.well-known/openid-configuration` over public HTTPS on port 443, then confirm that the `jwks_uri` in it resolves.
- `explicit_url`: fetch the configured JWKS URL directly.
- `inline`: Anthropic fetches nothing, so confirm that the issuer's signing key has not rotated since you registered the keys.

In the two fetching modes, an issuer that rotated its key and signed with it immediately can see failures for up to a minute while Anthropic's JWKS cache refreshes.